**How does `[DOWNLOAD_BLOCKED]` differ from `[DOWNLOAD_GOT_WEB_PAGE]` in Claude Desktop SSH sessions?**

Both mean that the device couldn't download the remote server or the engine, but for different reasons.

With `[DOWNLOAD_BLOCKED]`, a proxy, a firewall, or the download server refused the download, for example with HTTP `403` or `407` or a certificate error. The message reads `Check your proxy or firewall settings, or ask your IT team to allow <address>`.

With `[DOWNLOAD_GOT_WEB_PAGE]`, a web page arrived where the download should have been, such as the network's sign-in page or a proxy's block page. Its message is `Sign in to your network or ask your IT team to allow <address>`.